One diagnostic screen in a car-rental support tool must send its Claude requests to a different address from the rest of the Java application. The developer's draft builds a second client each time the screen opens, which brings a second set of connections and threads with it.

The Anthropic Java SDK offers `withOptions()` for this. It can be called on any client or service, and it provides a temporarily modified configuration that runs on the same connection and thread pools:

```java
AnthropicClient client = AnthropicOkHttpClient.fromEnv();

AnthropicClient clientWithOptions = client.withOptions(optionsBuilder -> {
    optionsBuilder.baseUrl("https://example.com");
    optionsBuilder.maxRetries(42);
});
```

The diagnostic screen makes its calls through `clientWithOptions`, which uses the other base URL and a retry limit of 42. Nothing changes for `client`, so the rest of the tool keeps its original settings and there is nothing to restore afterward.